**Q: Is there one test for app versus chat in an MCP App?**

Yes. For an MCP App (an interactive interface shown within Claude's conversation), ask what the interaction needs. If it requires language understanding, or if it generates a response from Claude, it goes through chat. If it's a direct UI action on content that your app already controls, handle it in the app.

Take an app that displays message search results. Sorting those results is a direct action on content the app holds, so the app does it. Asking what a thread means needs Claude to interpret language and reply, so the user asks in Claude's chat input. Either condition, language understanding or a response from Claude, is enough to send the interaction to chat.